`credentials()`, chained as `client.beta().organization().claude_tag().bundles().credentials()` in the Anthropic Rust SDK, is the beta sub-resource for the credentials of a Claude Tag bundle. Two of its methods use the collection path `/v1/organizations/claude_tag/bundles/{bundle_id}/credentials`. `create(CredentialCreateParams)` sends `POST` and returns a `BetaClaudeTagBundleCredential`, and `list(CredentialListParams)` sends `GET` and returns `Page<BetaClaudeTagBundleCredential>`.

```rust
// params is a CredentialCreateParams
// awaiting returns BetaClaudeTagBundleCredential
client.beta().organization().claude_tag().bundles().credentials().create(params).await
```